A hotel-booking company deploys the same chat assistant in several parts of the world and wants one Claude model everywhere, changing only the routing part of the model name per deployment on Amazon Bedrock's `bedrock-runtime` endpoint.

That routing part is the inference profile prefix, which sets where AWS sends the request. Eight models are listed with all five prefixes (`global`, `us`, `eu`, `jp`, `au`):

| Model | Base ID |
| :-- | :-- |
| Claude Opus 5.5 | `anthropic.claude-opus-5-5` |
| Claude Opus 4.8 | `anthropic.claude-opus-4-8` |
| Claude Opus 4.7 | `anthropic.claude-opus-4-7` |
| Claude Sonnet 5.5 | `anthropic.claude-sonnet-5-5` |
| Claude Sonnet 4.6 | `anthropic.claude-sonnet-4-6` |
| Claude Sonnet 4.5 (deprecated) | `anthropic.claude-sonnet-4-5-20250929-v1:0` |
| Claude Haiku 5.5 | `anthropic.claude-haiku-5-5` |
| Claude Haiku 4.5 | `anthropic.claude-haiku-4-5-20251001-v1:0` |

With Claude Sonnet 5.5, for instance, one deployment sends `jp.anthropic.claude-sonnet-5-5` and another sends `eu.anthropic.claude-sonnet-5-5`. AWS's Anthropic model cards show the regions where each ID works.